An entry in Claude Code's `sandbox.network.allowedDomains`, the list of hosts pre-allowed for sandboxed commands, can end in an optional `:port` suffix. The suffix limits the entry to that one port, so `api.example.com:443` pre-allows port 443 only. Leaving the port off makes the entry match every port. As a result, a portless `localhost` entry or a portless IP entry matches every service on that host.

```json
{
  "sandbox": {
    "network": {
      "allowedDomains": ["api.example.com:443"]
    }
  }
}
```